**Naming rules for `x-mcp-header` values? Can I use both "Region" and "region" in one tool?**

No, those two collide. In Model Context Protocol (MCP) revision 2026-07-28, the `x-mcp-header` value supplies the `{name}` in the `Mcp-Param-{name}` HTTP header, and it must be case-insensitively unique among all `x-mcp-header` values in the tool's `inputSchema`.

Three other rules govern the string itself:

* It must not be empty.
* It must match HTTP field-name token syntax (`1*tchar`, RFC 9110 Section 5.1).
* It must not contain control characters, including carriage return (CR, `\r`) or line feed (LF, `\n`).

Streamable HTTP clients must reject a tool definition that breaks any of these rules, leaving the tool out of the `tools/list` result.